Claude Platform on AWS accepts two forms of authentication: AWS IAM with SigV4 request signing, or a Claude Platform on AWS API key. Amazon Bedrock, on both `bedrock-mantle` and `bedrock-runtime`, likewise accepts AWS IAM (SigV4), but its key-based alternative is an Amazon Bedrock API key.